**Testing a Claude Code mod with non-default `userConfig` values**

A Claude Code mod whose manifest declares `userConfig` values gets them as the second argument of its `register(on, options)` function. To see how the mod behaves with a different setting, a test can override just that value; everything it omits keeps the default from the manifest. In the TypeScript test kit, `claude-code/testing`, the overrides go in the object between the test's name and body, under the field named `options`, for example `{ options: { greeting: 'yo' } }`.